**Experimental settings in Anthropic's computer and browser use guidance**

"Experimental settings" is the heading under which Anthropic's May 13, 2026 article "Best practices for computer and browser use with Claude" placed batch tools, which run several actions in one tool call, and the advisor tool, which lets an executor model consult a higher-intelligence model. Anthropic described them as techniques it had been testing that showed promise but were not yet blanket recommendations. Each trades off complexity or cost for a potential lift on specific kinds of workloads, and Anthropic expected the guidance to evolve quickly.